**A chart showed up under some MCP metrics output in Claude Code, and I never asked for one. What is drawing it, and can I stop it?**

That is most likely easel, a built-in mod introduced in Claude Code 2.1.330. It draws charts in two situations: when you ask for one, and under metrics results returned over MCP. The second kind are the automatic charts, and you can switch them off in `/config`.

Not everyone gets easel. The 2.1.330 release made it available on the Pro and Max plans and, where available, on Team and Enterprise. The supported operating systems are macOS and Linux.